**A server job that has run for a week**

After seven days, a job started through an MCP (Model Context Protocol) server in a claude.ai chat or Claude Code cloud session may still be working even though tracking has ended. From a chat, have Claude use the other tools that server offers to learn the outcome. From a cloud session, a request to check the task again is the right move. Claude describes this state as the MCP task reaching its seven-day tracking limit, an MCP task being a tool call that the server handles as a long-running job.